`tool_runner()`, `toolRunner()`, `ToolRunner()` and `NewToolRunner()` are the spellings of the Anthropic SDK's tool runner, which handles tool execution automatically. It receives the Model Context Protocol (MCP) tools that the client-side MCP helpers have converted into Claude API tools. The full call path depends on the SDK language:

- Python: `client.beta.messages.tool_runner()`
- TypeScript: `client.beta.messages.toolRunner()`
- Java: `client.beta().messages().toolRunner()`
- PHP: `$client->beta->messages->toolRunner()`
- C#: `client.Beta.Messages.ToolRunner()`
- Go: `client.Beta.Messages.NewToolRunner()`